**If I hand Claude Opus 4.8 exact colors and measurements for a web page, does it honor them or drift back to cream and serif?**

Claude Opus 4.8 follows explicit specs precisely, which makes a concrete brief a reliable way to replace its default cream-and-serif frontend style. Cover the visual direction, hex palette, typography, corner radius, layout sections, and button hover transitions. A condensed example:

```text
Direction: cold monochrome, pale silver-gray deepening into blue-gray and near-black.
Palette: #E9ECEC, #C9D2D4, #8C9A9E, #44545B, #11171B.
Type: square, angular sans-serif with wide letter spacing.
Radius: 4px on cards, buttons, inputs, and media frames.
Sections: hero, benefit grid, ingredients, CTA.
Buttons: flat, hover with transition: all 160ms ease out.
```

Vague wording such as "don't use cream" behaves differently and tends to produce another fixed palette.